**Marketplace takedown and cease-and-desist letter compared**

The cease-desist skill in the ip-legal plugin of Anthropic's claude-for-legal repository treats infringement on an online marketplace as a case with two tracks. If the accused conduct is on Amazon, Etsy, eBay, Alibaba, TikTok Shop, AliExpress, Walmart Marketplace or a Shopify-hosted storefront, Claude is told to flag the platform's brand-protection or IP-infringement reporting path. The skill calls it a faster, cheaper parallel track that needs neither a cease-and-desist letter (C&D) nor litigation.

| | Platform report | C&D |
|---|---|---|
| Timing, according to the skill | Often resolves in days | Gives the infringer time to sell through inventory while negotiating |
| Off-platform conduct | Cannot reach it | Covers the DTC (direct-to-consumer) site, wholesale, social and physical retail |

Six reporting programs are named:

- **Amazon Brand Registry**, for trademark and copyright takedown and counterfeit removal
- **Etsy IP Infringement reporting**, with trademark, copyright and patent forms
- **eBay VeRO**, the Verified Rights Owner program
- **Alibaba IPP**, the IP Protection Platform
- **TikTok Shop IP Protection**
- **Shopify DMCA / trademark reporting**

Choosing one track does not rule out the other. For marketplace-based conduct the skill recommends filing both, with the letter addressing what happens away from the platform. The decision is also recorded: the pre-send brief, an internal document prepared before the letter goes out, notes whether the parallel takedown has been filed, is queued, or is declined, and if declined, why.